A field engineer tethered to a throttled mobile hotspot starts `claude update`, watches it crawl, and eventually sees `Download timed out: exceeded the total deadline`. The hotspot never disconnected, so the failure puzzles her.

Claude Code puts a limit on how long the binary download may take. When `claude update` or `claude install` keeps its connection open but has not finished after 10 minutes, it gives up with this message. That differs from `The connection dropped while downloading the update`, which appears when the connection closes mid-transfer.

Because slowness caused the failure, the remedy is a better link. She moves to a faster or less throttled network, such as the office Wi-Fi, and reruns:

```bash
claude update
```